To ask a follow-up question that depends on earlier turns, a TypeScript program using the Claude API lists those turns in order, puts the new user message at the end, and sends the lot in one Messages request. The SDK type that describes such a list is `Anthropic.MessageParam[]`.

```typescript
import Anthropic from "@anthropic-ai/sdk";

const client = new Anthropic();
const messages: Anthropic.MessageParam[] = [
  { role: "user", content: "My name is Alice." },
  { role: "assistant", content: "Hello Alice! Nice to meet you." },
  { role: "user", content: "What's my name?" },
];

const response = await client.messages.create({
  model: "claude-opus-5-6",
  max_tokens: 16000,
  messages,
});
```